Anthropic support, at support.claude.com, is the last resort for an organization locked out by its IP allowlist, the beta setting that restricts Claude Platform or Claude Enterprise access to listed IP ranges. Ask support to turn the allowlist off. This step is meant for the case in which no admin or owner can get to the allowlist settings page.